Setting up an agent that works on a GitHub repository in Claude Managed Agents splits into a declaration step and an attachment step. Step one says which MCP server and tools the agent has, and no credential appears there. In the Python SDK that step is `client.beta.agents.create(...)`. Step two supplies the environment (the reusable container template), the vault containing the GitHub MCP OAuth credential, and the repository to clone. That step is `client.beta.sessions.create(agent=agent.id, environment_id=env_id, vault_ids=[vault_id], resources=[...])`, where `agent.id` comes from the object returned by step one.